A manufacturing data analyst is building a spreadsheet for engineers to list design alternatives, one per line. She needs to decide which columns must always be filled and which may stay empty.

Her guide is the variant manifest contract in Anthropic's claude-for-manufacturing plugin, which defines what `design-space-explore` hands to `trade-study-report`. The manifest has one row per variant, and the contract calls the rows the part that must survive being typed by hand.

Four row fields are always required. `variant_id` is stable and traceable to its parameter set. `parameter_values` has one entry per parameter in the header's `parameters_varied` list. `status` says what happened to the variant. `source_ref` records where the row's values came from. Two fields are optional: `document_ref`, which is absent on a hand-authored row, and `analysis_results`. A row in the contract's worked example begins:

```yaml
variants:
  - variant_id: V-001
    parameter_values: { wall_thickness: 3.0, rib_count: 2 }
    status: generated
```